Grace is building an admin page for her fintech startup's engineers. After someone edits where Claude spans are exported, her code makes a second call just to refresh the screen.

The update response already carries the destination. A successful request to the Claude API's beta Update a Telemetry Destination endpoint (`POST /v1/organizations/telemetry_destinations/{destination_id}`) returns a `BetaTelemetryDestination` object, which describes the organization's OpenTelemetry export target. Its fields are `id`, `created_at`, `updated_at`, `display_name`, `endpoint_url`, `header_names`, `state`, `type`, `workspaces`, `traces` and `delivery_health`. Headers appear as a list of names. The two nested objects look like this:

```json
{
  "traces": {
    "content_mode": "metadata_only",
    "enabled": true,
    "endpoint_url": "endpoint_url",
    "max_content_bytes": 0
  },
  "delivery_health": {
    "traces": {
      "last_error": "last_error",
      "last_error_at": "2019-12-27T18:11:19.117Z",
      "last_success_at": "2019-12-27T18:11:19.117Z"
    }
  }
}
```

Grace can render her page directly from that 200 response.